**Q: Our company has a parent organization with several linked ones under it. Can I list a child organization's plugin marketplaces using a key made at the parent level?**

Yes, provided it's a `read:org_audit` or `read:compliance_org_data` key created for all of the parent's linked organizations. On `GET /v1/organizations/plugin_marketplaces`, in the Claude API's beta Plugins API for Claude Enterprise, set the `organization_id` query parameter to the child you want to read instead of the organization the key was created in. Give either the child's UUID or its `org_`-prefixed ID.

Two errors are possible. A value in neither form returns a 400. A 404 comes back when the organization isn't a child of the key's parent, or when the Plugins API isn't available there. The `read:compliance_org_data` scope also works only while the Compliance API is enabled.